No identity provider is registered with Claude Platform for a small vineyard-management app, and its developer wants a Claude agent to reach the private harvest-log MCP server without setting one up. He wonders whether that shuts him out.

It does not. MCP tunnels on Claude Platform, in research preview with access by request, include a manual flow that skips programmatic access, the recommended option based on Workload Identity Federation. Skipping it is fully supported.

The manual steps follow tunnel creation in the Claude Console. He gets the tunnel token from the tunnel's detail page, generates a CA certificate and registers it on the tunnel himself, and supplies the token and his server certificate as secrets to the tunnel stack, which runs inside his network. The Helm and Docker Compose deploy guides each have a **Without programmatic access** tab for this path.